**The "policy isn't fully applied" message in Claude Desktop SSH sessions**

This message follows a failed policy check, in which Claude Desktop 3.6556.1 or later asks Claude Code on an SSH host which permission rules apply:

```text
Your organization's policy isn't fully applied on <host>. Ask your admin or whoever manages that machine to check its Claude Code managed settings. Setting "parentSettingsBehavior": "merge" there usually fixes this, unless it's already set.
```

The session continues. A session that already shows the sandbox's `overridden` message doesn't show this one. If Claude Code says which settings it applies, the text also names the missing limits. On a device that uses the local configuration file, it can begin with `The policy set in Setup`.